**New to this. The Activity Feed event has extra fields and lacks some others. How do I map it onto a transparency log leaf?**

Start from the leaf version's field list and fill it from the event. These rules apply to the Access Transparency transparency log, in beta on the Claude Compliance API, where a leaf is the entry hashed for one event.

Anything served outside the version's set is ignored. `workspace_uuid` drops out, and so does `transparency_log_leaf_index`, the pointer to the event's leaf.

A required field always gets a key. If the event omits it or serves `null`, write `null`. An event with no `workspace_id`, for instance, yields `"workspace_id":null`.

Keep empty strings as they are: `""` and `null` are different values, and converting one into the other changes the bytes you hash.